**No conversation ID for MCP Apps, and the workaround**

Developers looking for a Claude-supplied conversation ID will find none in an MCP App's `hostContext`, and the arguments of the tool call lack one too. The gap matters for an app that wants a fixed `ui.domain` and also wants each conversation to elect its own newest widget copy. Such an app has its server create an identifier, for example one UUID per client connection, and send it back in `structuredContent`, where the widget reads it and adds it to the `BroadcastChannel` name. That server-generated identifier is the scope key.